Three things carry over when a harness hands a running Claude API conversation to another model: the history, the beta header used for preserved thinking, and the binding object that goes with that header. The history includes its thinking blocks, even those the new model cannot read, because the API leaves those out by itself. It may differ in one respect only, which is the omission of `role: "system"` messages for a model that doesn't accept them. In request terms, the pattern is identical `messages`, the same beta header, and `block_binding` left in place.